**Q: Steps to move Claude Approvals from observe mode to enforcing?**

Claude Approvals, the GitHub pull request check driven by `.claude/approvals.yml`, switches over in four steps, in this order:

1. Delete the `mode: observe` line from the policy file and merge that change.
2. Rerun Approvals on open pull requests: five minutes after the merge, comment `@claude approvals rerun` on those whose check title starts with **(observe mode)** or **Observe mode ended**. Fork pull requests also need a read-through and the latest commit's full SHA.
3. Require the **Claude Approvals** check in GitHub, with the Claude app as its source.
4. Confirm that Approvals blocks a merge.

Keep open pull requests out of the merge queue until step 2 has covered them, and change GitHub's required approval count only after step 4.